**Runway Dev in the Claude marketplace: what the plugin covers**

Runway Dev is a plugin listed in the Claude marketplace on claude.com, at claude.com/marketplace/plugins/runway-dev. According to its listing, the plugin does two kinds of work: it offers integration guidance, and it connects to the user's own Runway Dev account.

The guidance concerns generative media. Runway Dev advises on integrating video, image and audio generation, and it covers two routes for doing so: the Runway API and Runway's official SDKs (software development kits). A developer adding generated video to an application falls within this scope, and so does one working with images or audio.

The account connection adds a set of specific actions, which the listing describes with two verbs, inspect and manage. A user who has connected a Runway Dev account can inspect three things: the available models, task errors, and recorded routing decisions. The same user can manage two things: Model Routers, and real-time avatars that already exist.

Two qualifiers in the listing narrow the scope. It says "existing real-time avatars", so the avatar capability it describes is the management of avatars that are already there. It also says "recorded routing decisions", so the decisions open to inspection are those that have been recorded.

Taken together, Runway Dev pairs advice on building with Runway's API and official SDKs with a view into the user's account: its models, task errors, Model Routers, avatars and routing records.